A structured log row cannot hold everything about a matter, so a narrative file records the rest. Under a role-dependent work-product header, it covers identification, conflicts, risk triage, materiality, outside counsel, internal owners, legal hold and key dates. It then gives the initial theory, open questions about what is not yet known, and a table listing seed documents with their paths. This file is `matter.md`, saved under `matters/[slug]/` by the `/matter-intake` skill of the litigation-legal plugin in anthropics/claude-for-legal.